An IT developer at an engineering consultancy keeps a tool that mirrors the company's Claude Enterprise groups and roles into an internal directory. Following an SDK upgrade, role names come through empty and groups appear to have no roles.

The tool calls the RBAC (role-based access control) endpoints, exposed as `.rbac_groups` and `.rbac_roles` under `client.beta.organization` in Python spelling. On API version `2026-10-21`, which newer SDK and `ant` CLI releases send by default, these responses omit three old fields without any error:

| Endpoints | Old field | New field |
| --- | --- | --- |
| RBAC groups: create, list, retrieve, update | `roles` | `role_ids` |
| RBAC group members: list, add, remove | `group_id` | `rbac_group_id` |
| RBAC roles: list, retrieve | `name` | `display_name` |

The developer reads `role_ids` from each group, `rbac_group_id` from each member response, and `display_name` from each role.